Programmatic tool calling fits a run of tool calls on the Claude API that needs no reasoning between one call and the next. Claude writes one script that makes every call, and the model is not sampled again until the script has finished. The feature carries a fixed overhead, which limits where it pays off. A job made of a few small calls gains little, and so does a chain in which each call depends on the model reading the previous result.